# Decision Guide: Where a Rollup Request Goes in the TRES Finance Plugin

The `tres-rollup-rules` skill in the TRES Finance plugin for Claude Code proposes rollup rules. These rules collapse repetitive sub-transactions into one aggregated entry per day or per month, for cleaner ERP integration. The skill derives its proposals from an organization's own transaction patterns, and it can list and delete rules as well.

**Is the request about rollups at all?** The skill is meant to trigger when someone asks about aggregating or consolidating transactions, cutting transaction noise, or rolling up gas fees, staking rewards or micro-transactions. Typical phrases are "suggest rollup rules", "too many transactions" and "daily rollup". An explicit request is not always needed: the skill tells Claude to suggest rules proactively if a wallet has too many transactions, high-frequency activity or noisy ledger entries.

**What does the user want done?**

| Request | Route |
|---|---|
| Suggest, create or propose rules | The full discovery pipeline, Steps 0–6 |
| "show my rollup rules" | List the existing rules, then stop |
| "delete a rollup rule" | The skill's separate deletion procedure |
| "review this specific rule" or "what would this rule match" | Hand off to `tres-rollup-review` |

The first row is the main flow, which the skill calls data-driven discovery. Claude finds candidates in the data, validates each one against real transactions, and only then presents and creates them.

**Is a rule already specified?** Computing the exact impact of one already-specified rule belongs to the separate `tres-rollup-review` skill. Reviewing submitted or pending rules belongs there too.